Token counting is exposed in the Claude API TypeScript SDK as `client.messages.countTokens`. Given the content of a planned request, the method returns the number of input tokens in it, before the real request is sent. That number lets a developer estimate input cost in advance. The count concerns input, so the resulting estimate is for the input side of the request.

```typescript
const countResponse = await client.messages.countTokens({
  model: "claude-opus-5-6",
  messages: messages,
  system: system,
});
console.log(countResponse.input_tokens);
```